**Q: Charts in initiating-coverage reports: how many, made with what, and when?**

The report template of the initiating-coverage skill, part of the equity-research plugin in Anthropic's anthropics/financial-services repository, tells Claude to generate 20-30+ chart images. They are to be made in Python with matplotlib or plotly, and the order matters: the images are generated before the Word document is created, a point the template stresses by writing "BEFORE" in capitals.

Once the files exist, Claude is to insert the actual PNG or JPG chart files into the Word document at appropriate locations. The template's formatting guidance restates this as "20-30+ ACTUAL CHART IMAGES", generated as image files and then embedded within text sections using the DOCX skill, which is the skill that builds the .docx report.